The defaults `medium` and `high` belong to different Claude models. A request with no effort specified runs at `medium` on Claude Opus 5.5, Claude Opus 5.6 and Claude Sonnet 5.6, while the same omission on Claude Opus 5 yields `high`. A C# developer who wants deeper or shallower thinking from the first three models changes the effort level, which the Anthropic C# SDK exposes as `OutputConfig.Effort`.